**The MCP connector and tunneled servers**

The MCP connector is the Claude Platform feature through which the Messages API calls tunneled servers, meaning private Model Context Protocol (MCP) servers exposed by an MCP tunnel (research preview). The request follows the connector's standard format, including its beta header, and only the `url` is specific to the tunnel. In the Python SDK:

```python
client = anthropic.Anthropic()

response = client.beta.messages.create(
    model="claude-opus-5-6",
    max_tokens=1000,
    messages=[{"role": "user", "content": "Use the hello tool to greet tunnel."}],
    mcp_servers=[
        {
            "type": "url",
            "url": "https://echo.YOUR_TUNNEL_DOMAIN_HERE/mcp",
            "name": "echo",
        }
    ],
    tools=[{"type": "mcp_toolset", "mcp_server_name": "echo"}],
    betas=["mcp-client-2025-11-20"],
)
```